**My guard aborts any Claude tool-call turn whose `stop_reason` isn't `tool_use`. Is that too strict for `pause_turn`?**

It is on `@anthropic-ai/sdk` 0.121.0 and later. Starting with that release, the TypeScript beta tool runner (`client.beta.messages.toolRunner`) resumes a turn that ended in `pause_turn` by itself, so your guard should let it through alongside `tool_use`:

```typescript
class TruncatedToolInput extends Error {}

// after each turn's events
const message = await messageStream.finalMessage();
const hasToolUse = message.content.some((b) => b.type === "tool_use");
if (hasToolUse && message.stop_reason !== "tool_use" && message.stop_reason !== "pause_turn") {
  throw new TruncatedToolInput(`tool input cut off by ${message.stop_reason}`);
}
```

Every other stop reason on a turn with a tool call, such as `max_tokens`, still halts the loop before the tool runs.